**`domain` attribute of `anthropic_beta_tunnel`**

`domain` is a read-only String attribute of the `anthropic_beta_tunnel` data source in the Anthropic Terraform provider. It holds the hostname that Anthropic assigns to an MCP tunnel, the connection that lets Anthropic reach MCP servers inside a private network. The value is globally unique and is never reused, even after the tunnel is archived.

```hcl
data "anthropic_beta_tunnel" "example" {
  tunnel_id = "tnl_..."
}

output "tunnel_domain" {
  value = data.anthropic_beta_tunnel.example.domain
}
```